A chatbot-builder platform has a hotel group as a client. The hotel's staff use the product to draft internal procedures, and the hotel also runs a guest-facing concierge bot on it. Anthropic has approved the hotel's application, and the platform's developer plans to switch the whole account over with one flag.

One flag is too coarse. On Claude Platform, when an end customer approved for zero data retention (ZDR) serves Claude to its own customers, only its internal use gets ZDR. The rest of its requests must stay in the workspace with 30-day retention.

Once the data retention exemption status on the hotel's Claude API user profile is `active`, the developer splits its traffic by purpose. Staff requests for internal procedures go through the workspace with ZDR. Requests from the concierge bot, which serves the hotel's guests, continue through the workspace with 30-day retention.